# Processing many Claude Messages API requests at once

A developer who has many Messages API requests to run can submit them together as one Message Batch, which is a collection of Message creation requests. The work begins as soon as the batch exists, and the developer should allow as long as 24 hours for it to complete. This is the job of the Claude API's Message Batches API, and the call that submits the batch is Create a Message Batch, a `POST` to `/v1/messages/batches`.